The `ncr-writeup` skill in Anthropic's Claude for Manufacturing plugin asks for more than a list of matches from its recurrence search, the check for earlier cases of a defect made when a nonconformance report (NCR) is written. For any match, Claude is told to report whether the earlier corrective action held. The skill calls this "the highest-value line in the whole chain."